# Worked example: a WACC vs terminal growth table under the dcf-model skill

This example follows the illustration in the dcf-model skill from Anthropic's anthropics/financial-services repository, which guides Claude in building discounted cash flow models. The model's base WACC (discount rate) is 9.0% and its base terminal growth rate is 3.0%.

**Setting the axes.** The skill's rule is:

```
axis_values = [base - 2*step, base - step, base, base + step, base + 2*step]
```

With a step of 0.5 points, the WACC rows become 8.0%, 8.5%, 9.0%, 9.5% and 10.0%, and the terminal growth columns become 2.0%, 2.5%, 3.0%, 3.5% and 4.0%. Five values on each axis is an odd count, so the grid has a true center at 9.0% and 3.0%.

**Writing one cell.** Cell B88 represents WACC of 8.0% and terminal growth of 2.0%. It reads WACC from the row header `$A88` and growth from the column header `B$87`:

```
=([SUM of PV FCFs using $A88 as discount rate] + [Terminal Value using B$87 as growth rate and $A88 as WACC] - [Net Debt]) / [Shares]
```

The result is the implied share price for that pair of assumptions.

**Filling the grid.** All 25 cells need such a formula. The model has three 5×5 tables, so 75 formulas are required, and the skill has Claude generate them with a nested loop rather than leaving placeholder text. Its pseudocode:

```python
for row_idx, wacc_value in enumerate(wacc_range):
    for col_idx, term_growth_value in enumerate(term_growth_range):
        formula = f"=<DCF recalc using {wacc_value} and {term_growth_value}>"
        ws.cell(row=start_row+row_idx, column=start_col+col_idx).value = formula
```

**Checking the center.** The 9.0% / 3.0% cell must match the implied share price in the valuation summary. It gets bold type and the medium-blue fill `#BDD7EE`, which marks the base case visually.